**Q: Can I mix strategies? One Claude turn asked for two searches and a database write. I'd like to fire the searches together and do the write afterwards.**

Yes. When a response contains several `tool_use` blocks (Claude's tool requests), the Claude API prescribes no execution order, and scheduling is your decision. Three approaches are allowed: concurrent execution with something like `asyncio.gather` or `Promise.all`, sequential execution in the order the blocks appear, or any combination that suits your tools. Your plan is a combination.

The exceptions are the computer use tool and the browser use tool. When one turn contains several of their calls, run them sequentially in the order they appear and stop at the first failure.

Whichever schedule you choose, send all the `tool_result` blocks together in the next user message.